**From an anonymous object to a JSON schema property in C#**

A parameter such as "a city name, given as a string" reaches Claude as a piece of JSON schema. In the Claude C# SDK's beta tool runner, which automates tool calls, you spell that piece out yourself: serialize an anonymous object into a `JsonElement` and store it in a dictionary under the parameter's name. That dictionary becomes `Properties`, the mandatory names become `Required`, and together they form the tool's `InputSchema`.

```csharp
InputSchema = new InputSchema
{
    Properties = new Dictionary<string, JsonElement>
    {
        ["city"] = JsonSerializer.SerializeToElement(
            new { type = "string", description = "Name of the city" }
        ),
    },
    Required = ["city"],
},
```